When a response ends because it reached a limit, Anthropic's API can carry it on, provided the caller sends the beta value `resumption-2026-10-08` and turns on the setting called `resumption`. A different need, controlling how long the server keeps working on one request, is met by `server_timeout_minutes`. Both came to the `ant` CLI, Anthropic's command-line client, together in release 2.24.0 on 2026-12-22, under the heading of resumption and server timeouts.